**Making one mod drawing work across apps**

Not every app that shows a Claude Code session draws every element a mod can return. A mod (a plugin that adds drawings, commands, or behavior through hooks) may therefore look right in the terminal and show nothing in VS Code or the Desktop app. To handle an element that an app lacks, branch inside the hook and give that app a different tree, one it supports. The property to inspect for this decision is `e.surface`.